**"Usage limit reached" on a custom Claude for Android widget**

"Usage limit reached" is shown by a custom Claude for Android widget that asks Claude when the plan's limit has been passed and there are no usage credits to cover the request. The message can stay for 30 minutes or more after credits are added. Custom home screen widgets are in beta on the Pro, Max, and Ultra plans.